**Q: My Claude Code mod uses a `*` hook to add a `$` noun when the engine is created, and it has stopped adding anything. `claude plugin validate` also fails. What changed?**

Claude Code 2.1.323 (November 12, 2026) changed mods so that a `*`, namespace or negated hook on `engine.create` only observes. To add or withhold a `$` noun, your mod has to hook `engine.create` by name, not through a wildcard.

That release also made `claude plugin validate` fail any mod whose `engine.create` hook isn't written in the one accepted form, so check how yours is written. Mods that are already installed keep loading despite that validation rule.